After each game, a terminal chess trainer asks Claude to comment on the player's blunders. Its Rust developer already loops over a stream of events and wants the commentary to show up word by word, yet his `print!` output lags behind, and adding a flush call produced a compile error.

With the Claude API Rust SDK, live printing takes a text check, a print and a flush inside the event loop, plus one import. `event.text_delta()` returns the newly arrived text when the event has some, so `if let Some(text)` skips the other events. `flush()` pushes each piece to the terminal immediately, and it requires `use std::io::Write;`, the line he was missing.

```rust
use std::io::Write;

let mut stream = client.messages().create_stream(params).accumulate().await?;
while let Some(event) = stream.try_next().await? {
    if let Some(text) = event.text_delta() {
        print!("{text}");
        std::io::stdout().flush()?;
    }
}
```